Stage 1 (Default Attack Surface Reduction) of the Claude Security plugin's attack-surface-analysis skill has Claude adversarially review every gate patch before it goes to validation. A gate, the change that puts unused code out of an attacker's reach, is itself new code and can introduce new bugs, including memory-safety bugs. The stage's report also has to say that a rewrite of a gate, whether by the user or by a maintainer, is new code again and needs the same review.